Agentic SOAR, the adaptive next generation of Security Orchestration, Automation, and Response described in Anthropic's Zero Trust for AI agents guide, could take several response actions against suspicious traffic or behavior. The guide lists automated quarantine or isolation at the network or system level, dynamic access control adjustments at the user or resource level, session termination, and credential revocation. All of them would be executed through the identity-based isolation and short-lived-credential infrastructure built in Part III of the guide.